An infrastructure engineer who runs Kubernetes clusters is used to features being sorted into alpha, beta and GA. Starting on a Model Context Protocol (MCP) project, he asks whether MCP grades its features in a similar way.

An earlier proposal, SEP-2596, left "feature maturity tiers" as an open question and pointed to that same alpha/beta/GA model in Kubernetes. SEP-3392, created on 2026-09-25, answers the question for MCP extensions.

The names he will meet are Experimental, Beta and Stable, plus promotion into the core specification. An Experimental design may change or disappear, Beta welcomes real usage and documents breaking changes, and Stable behavior is fixed within a protocol revision. He can read the stage from the directory inside an `ext-<area>` repository, such as `specification/beta/`. SEP-3392 settles the maturity question for extensions specifically.